PIPEDA, Canada's federal privacy law, appears in the compliance-check skill of Anthropic's legal plugin as a consent-based framework under OPC oversight that is "being modernized". Singapore's PDPA appears in the same table of regulations to monitor with three differentiators: a Do Not Call registry, mandatory breach notification and PDPC enforcement. OPC and PDPC are the skill's abbreviations for the bodies that oversee or enforce each law. The skill warns that regulatory requirements change frequently and that it does not give legal advice.